The legal-builder-hub cold-start-interview skill (anthropics/claude-for-legal) has a path for practices outside its standard categories, such as international arbitration, public international law, amicus-only work, academic consulting, a pro bono panel, tribal court, military justice or maritime. It tells Claude to ask for a description in the user's own words and build the profile from that. Claude flags which template fields were filled, adapted or left empty. The skill's stated reason: "A profile built from a forced fit is worse than a sparse profile built from what's actually true."